Control premium, as defined in the valuation reference of the initiating-coverage skill in Anthropic's equity-research plugin (anthropics/financial-services repository), measures how far an acquisition offer exceeds the target's unaffected price, which is its stock price 1-2 days before the deal announcement. It is calculated as part of precedent transactions analysis, the valuation of a company from past M&A prices, and the reference gives a typical range of 20-40%.

```
Control Premium = (Offer Price - Unaffected Price) / Unaffected Price
```